Three Anthropic organizations sit behind a language-practice product for corporate training departments, one per market. None are linked. The admin would prefer to sign once for no-retention handling and wonders whether joining them is a safe shortcut.

Where to accept the end-customer zero data retention (ZDR) terms depends on linking in the Verification Portal:

* **Not linked:** To keep the organizations separate, the admin accepts in each one.
* **Linked:** One acceptance, in an organization on the Claude API, covers every linked organization set to **Customer use**. HIPAA-ready organizations are excluded.

The shortcut exists, but a company can't undo a link itself. The admin first decides whether the three should stay separate. If not, the order is to check for reasons to wait, link the organizations at https://portal.anthropic.com/linked-accounts, and accept once.